# How to add a service account to a workspace with curl

These steps use the Claude API endpoint Add Workspace To Service Account to give a service account a role in a workspace.

**1. Get the right credential.** The endpoint needs an OAuth access token carrying the `org:admin` scope. Obtain one by running the command below, or through a workload identity federation rule. An Admin API key will not be accepted.

```bash
ant auth login --scope org:admin
```

**2. Collect the IDs.** You need the service account's ID for the `service_account_id` path parameter and the workspace's tagged ID for the `workspace_id` body parameter.

**3. Pick a role.** The `workspace_role` body parameter takes one of four strings: `"workspace_admin"`, `"workspace_developer"`, `"workspace_restricted_developer"` or `"workspace_user"`. This set is the type `NoBillingWorkspaceRole`.

**4. Send the request.** This call makes the service account a workspace admin. Replace the placeholder value `"workspace_id"` with the real workspace ID.

```bash
curl https://api.anthropic.com/v1/organizations/service_accounts/$SERVICE_ACCOUNT_ID/workspaces \
    -H 'Content-Type: application/json' \
    -H 'anthropic-version: 2026-10-21' \
    -H "Authorization: Bearer $ANTHROPIC_API_KEY" \
    -d '{
          "workspace_id": "workspace_id",
          "workspace_role": "workspace_admin"
        }'
```

Despite its name, the variable `$ANTHROPIC_API_KEY` has to hold the `org:admin` OAuth token from step 1. The `anthropic-version` header is optional for this endpoint.

**5. Change the role later if needed.** Repeat the request with a different `workspace_role`. When the service account is already an explicit member of that workspace, the value you send replaces the role it held before.